**Q: New to Claude Code plugins. Can I arrange the folders however I like, and do I need to create empty ones for the parts I'm not using?**

The locations are fixed, but empty folders aren't needed. Each kind of component in a Claude Code plugin goes in a set place under the plugin root. Skills go in `skills/`, subagents in `agents/`, hook configuration in `hooks/hooks.json`, and MCP server definitions in `.mcp.json`.

The plugin root is the plugin's own directory, the one you pass to the `--plugin-dir` flag:

```bash
claude --plugin-dir ./my-first-plugin
```

Here `my-first-plugin` is the root. Add only the directories you use. A plugin whose one component is a greeting skill, for example, works with its manifest at `.claude-plugin/plugin.json` and the skill at `skills/hello/SKILL.md`.